A model picker in a technical-writing workbench should enable its "continue long answers" switch only for models that support it. The product calls the Claude API directly and also deploys on Google Cloud and Microsoft Foundry.

The switch maps to Resumable Messages, which continue a paused response with a resumption token. They are in beta on the Messages API (header `resumption-2026-10-08`) for these models:

* Claude Fable 5.2, 5.1 and 5
* Claude Mythos 5.2, 5.1 and 5
* Claude Opus 5.6, 5.5, 5 and 4.8
* Claude Sonnet 5.6, 5.5 and 5
* Claude Haiku 5.5

This list holds on the Claude API, on Claude Models on Google Cloud (Anthropic managed and Google managed), and on Microsoft Foundry (hosted on Anthropic). Microsoft Foundry (hosted on Azure), Amazon Bedrock and Claude Platform on AWS have shorter lists, so they need their own entries in the picker.